**Q: My dice-rolling MCP server for Claude Code (`server.mjs`, JavaScript, MCP TypeScript SDK) prints `failed to listen on 3000`. What happened, and what should I be seeing?**

Another program is already using port 3000. Stop that program, then start the server again from the `mcp-quickstart` project folder:

```bash
node server.mjs
```

A successful start prints the address and keeps running:

```text
quickstart-server listening on http://localhost:3000/mcp
```

The process is not supposed to return you to the prompt. Leave that terminal open so the server stays up, and run your other commands, such as `curl` tests or Claude Code's `claude mcp` commands, in a second terminal window.